**Q: My scheduled Cowork task runs overnight. If it needs permission for something while I'm asleep, it just waits for me until morning, right? We're on a third-party deployment.**

It used to wait, but it doesn't anymore. In third-party (3P) deployments, Claude Desktop v18.57950.1 (2026-12-08) changed scheduled Cowork tasks so that a permission request with no answer is declined after two hours.

Claude then finishes the task without that step, and also without later steps that need your approval. Before the change, the task waited until you answered. When you review an overnight run, check whether any steps that needed approval were left out.